A nonprofit's software developer has heard that a community lender runs spoken surveys with AI. She wants to know which model it settled on, how it connects, and who takes the surveys.

The lender is Pacific Community Ventures (PCV), and the tool is AIKKA, its smartphone voice survey. PCV ran the same voice transcripts through several AI providers and compared how each categorized the responses. After that comparison it moved to Claude exclusively, running AIKKA on Claude Opus through the API. Chief Data Officer Sachi Shenoy said that Claude "always won out" on nuance and on the accuracy of the categorizing.

The AIKKA surveys run as part of PCV's national Good Jobs Community of Practice program, among small business owners and their workers.